**"Earlier in this session" in `/tasks`**

**Earlier in this session** is a row in Claude Code's `/tasks` list that reopens the transcripts of some subagents that have already left the list. Run `/tasks` in the terminal. If a detail view opens, press the key it labels `go back`. Then open the row and press `Enter` on a subagent. This requires Claude Code v2.1.319 or later.